The SDK span and the API span of one Claude request carry the same name, so a trace can list the request twice without anything being wrong. The first is emitted by the Anthropic SDK in your application and the second by the Claude API. Tell them apart by OpenTelemetry span kind or by `service.name`. When another library also traces the SDK, turn off one of the two, either that library's tracing or the SDK's.